**Q: New to plugins here. What happens if I start `/math-proof:siege` and one of its agents isn't showing up in my session at all?**

The run does not begin. The siege skill of the math-proof plugin needs three sub-agents, `math-proof-judge`, `math-proof-worker` and `math-proof-worker-deep`, and accepts each under its bare name or its scoped name, for example `math-proof:math-proof-judge`. If one of the three is listed under neither name, the skill instructs Claude to stop before round 1 and tell you that the plugin's sub-agents are not in this session's agent list. The steps it is to give you are these: open `/plugin` to check that math-proof is installed and enabled, restart Claude Code, and give the same `/math-proof:siege` line again.